**Project-level subagent frontmatter hooks in an untrusted folder (Claude Code)**

Frontmatter hooks of a project-level Claude Code subagent are skipped until the folder containing the agent file is trusted. The subagent itself still runs, and Claude Code logs an error to the debug log that explains how to trust the folder. The rule is stricter than the one for hooks in settings files in two ways: trusting a parent folder isn't enough, and a `-p` session doesn't count as trusted.